Dana is the Primary Owner of a Claude account already approved for Anthropic's Cyber Verification Program (CVP). Her firm plans two customer offerings, a staffed investigation service and an alert-triage tool, and she intends to send one rough form covering both and tidy it up later.

Neither shortcut works. CVP external use, meaning serving customers through a managed service or constrained product, is registered one offering at a time, and a submitted application can't be edited or withdrawn. For each offering, Dana should:

1. Review the Anthropic Cyber Defender Program Requirements that apply to the offering and her access tier.
2. Open Cyber Productization in the Verification Portal.
3. Select "Register an offering."
4. Complete the form, confirm the terms, accept the Anthropic Cyber Defender Partner Addendum, and submit.

She then repeats all four steps for the second offering.